A portfolio analyst at a small asset manager spends her mornings copying market figures into a chat with Claude before she can ask anything useful about them. She wants the assistant to reach professional financial data on its own.

FactSet AI-Ready Data is a listing in the Claude marketplace that addresses this. It connects FactSet's financial data and analytics to Claude through AI-powered tools, under the tagline "Access institutional-quality financial data and analytics." To set it up, the analyst opens the FactSet AI-Ready Data listing at claude.com/marketplace/plugins/factset and selects the "Add to Claude" button, which opens in a new tab. The listing names the tools that carry the data, among them FactSet_GlobalPrices and FactSet_Fundamentals.